Pyvar Arch Storage is a plugin listed in the Claude marketplace, and its subject is the storage architecture of the pyvar project. The listing's tagline reads "Arch: Redis cache, PostgreSQL/SQLAlchemy, S3/MinIO Parquet object store", which names three layers: a cache in Redis, a PostgreSQL database paired with SQLAlchemy, and an object store on S3 or MinIO that holds Parquet data.